An operations director sees Claude post "This channel is open to more than one Slack workspace" in a planning channel. She is puzzled, because her company paired only one Slack workspace with its Claude organization. The other workspace in the channel belongs to a newly acquired unit that has set nothing up.

Claude Tag posts this notice in her situation too. Besides channels whose workspaces all belong to one Claude organization, it appears in a channel shared with an unpaired workspace, meaning a Slack workspace not paired to any Claude organization. People from that unpaired workspace may be able to use Claude under her organization. The message is a notice that Claude is using the organization's default settings, and Claude goes on to answer the request.